One field must be present although Anthropic's OpenAI SDK compatibility layer disregards its value: `name` on a message with the `function` role, which carries its `content` as a string. The `tool` role differs when calling Claude this way. There `name` is simply ignored, `tool_call_id` works in full, and content can be either a string or an array of `text` parts.